The `matter-workspace` skill in the corporate-legal plugin of Anthropic's claude-for-legal repository manages per-client matter folders through the subcommands `new`, `list`, `switch`, `close` and `none`. The last of its numbered instructions to Claude reads: "Show the user what changed and confirm before writing." Claude is therefore to present the change and obtain the user's confirmation before it writes.